An online furniture retailer is using Managed Agents to rewrite thousands of product descriptions in one long session. Partway in, marketing decides the word "luxury" should no longer appear. The developer's first thought is to edit the agent's system prompt and carry on.

That route is closed while the session runs, because an agent's own `system` field cannot change during a session. Managed Agents instead accepts new system instructions through a `system.message` event. The developer sends one carrying the rule about "luxury", and it applies to that turn and to every later turn, so it does not need repeating.

This is the Managed Agents form of mid-conversation system messages. The Messages API delivers the same idea differently: there, a message with `role` `"system"` is appended to `messages` at the point where the instruction begins to apply.